**Q: Live system status in chat without typing "what's the status now?" over and over. Possible?**

Yes, real-time monitoring is a good fit for an MCP App, which is an interactive HTML interface that a Model Context Protocol server returns for the host to render in the conversation. A dashboard of live metrics, logs or system status needs continuous updates. The app keeps a persistent connection and refreshes what it displays as the data changes, so the user watches the dashboard and has no need to ask again. The ext-apps repository includes a ready-to-run `system-monitor-server` example. Host support for the MCP Apps extension varies by client.